700M+ professional profiles and 60M companies are the coverage figures given on one Claude marketplace listing, which says that pool of people and organizations powers research, enrichment, recruiting, lead generation and sales prospecting. The listing belongs to RocketReach, a connector for finding verified work emails, phone numbers and company data from within a Claude conversation.